A school librarian wrote a handout last term showing teachers which buttons to press in an AI tool. Half of the screenshots are already out of date, and she dreads redoing it every few months. She wants to teach something with a longer shelf life.

Anthropic's Claude Academy (academy.claude.com) groups several free courses under the name AI Fluency. These courses teach mindsets and mental models that are meant to hold up as models and features change, which addresses the problem her handout ran into. The group includes "AI Fluency: Framework and foundations", "AI capabilities and limitations", and "Building effective human-agent teams", which is in beta. She can take these courses herself and base her next teacher session on ways of thinking about AI instead of on screenshots.